Past events and live events of a Claude Managed Agents session come from different calls in the Anthropic Java SDK. History is a list that the code iterates with `client.beta().sessions().events().list(session.id()).autoPager()`. New activity arrives over SSE (server-sent events) from `client.beta().sessions().events().streamStreaming(session.id())`. Both belong to the beta API. A program that picks a session back up partway through combines them, reading history while the stream is already open:

```java
try (var stream = client.beta().sessions().events().streamStreaming(session.id())) {
    for (var past : client.beta().sessions().events().list(session.id()).autoPager()) {
        // record each past event's id
    }
    for (var event : stream) { // Java SDK 3.3.0+
        // handle events whose id was not recorded
    }
}
```